**Minimum request length for prompt caching on Claude Opus 5.5**

Prompt caching on the Messages API skips short requests. For Claude Opus 5.5, the minimum is 512 tokens, and the system prompt counts toward that total. While a conversation is still below that length, nothing is written to or read from the cache, so `cache_creation_input_tokens` and `cache_read_input_tokens` in the response's `usage` field both show 0. The 512 figure is stated for Claude Opus 5.5 specifically.